**Classifying failures: API error or network error**

*Terse one: Anthropic Go SDK, `err != nil`. How do I know if the API rejected me or the network is down?*

Test the error's type with `errors.As`. If the Claude API responded with a non-success status code, the error matches `*anthropic.Error`. Failures that don't come from the API have other types. When the SDK can't connect, for example, look for a `*url.Error`, which might have a `*net.OpError` wrapped inside it.

```go
var apierr *anthropic.Error
var urlerr *url.Error
var operr *net.OpError

if errors.As(err, &apierr) {
	// the API answered with an error status
} else if errors.As(err, &urlerr) {
	// for example, the SDK couldn't connect
	if errors.As(err, &operr) {
		// a lower-level network error is wrapped inside
	}
}
```

The inner `*net.OpError` isn't guaranteed, so don't make your handling depend on it.